**Can I request `sidebar` mode to put my MCP App in Claude's side panel?**

No. `sidebar` isn't a display mode in the MCP Apps SDK, which defines `inline`, `fullscreen`, and `pip`. If your view (a rendered instance of the app's UI) passes an undefined value to `requestDisplayMode`, no `mode` comes back, and the promise rejects with an invalid params error. A refusal by Claude behaves differently: that call resolves with the view's existing mode.

To reach the side panel, where it is available, request `fullscreen` inside a click or key handler, since Claude reports that mode for the panel too. Here `app` is the view's `App` instance:

```ts
const { mode } = await app.requestDisplayMode({ mode: "fullscreen" });
```